Messages from the launching agent are normal task direction for a Claude Code subagent. That includes course corrections sent in the middle of a task. The subagent acts on these messages within its own permission settings. A message from an agent has one clear limit: it doesn't count as the user's approval for a pending permission prompt.